**Q: New to this. A teammate told me that the Zoom SDK secret shouldn't ship inside our React Native app and that the server should create the JWT. Is that correct?**

Your teammate is right. The `zoom-meeting-sdk-react-native` skill, part of the partner-built Zoom plugin in anthropics/knowledge-work-plugins, states the rule in one line: "Keep JWT generation on backend, never embed SDK secret in app."

The rule has two parts. The JWT (JSON Web Token), which the skill's join pattern uses along with a `meetingNumber` and a password, is generated on your backend. The SDK secret is never placed in the iOS or Android app built with `@zoom/meetingsdk-react-native`. The skill also has an Auth and Token Model document at `concepts/auth-and-token-model.md`.